**Choosing scopes when creating a key for directory work**

Which scope an integration needs depends on what it reads from the Claude Compliance API. Reading the users of an organization, the members of a group, or the beta user-preference endpoint (Claude Enterprise organizations only) calls for `read:compliance_user_data` on the Compliance Access Key. The rest of the directory and settings endpoints, such as the organization list and effective settings, call for `read:compliance_org_data`. An integration that does both kinds of read needs both scopes.